The `anthropic-beta` header carries the value that Resumable Messages need on the Messages API:

```
anthropic-beta: resumption-2026-10-08
```

Resumable Messages are in beta on select models; on the Claude API these are Claude Opus 4.8 and Claude 5 and later models. The feature lets a long response pause with a resumption token and finish in a later request. A request that enables it sends this header together with a user message and `resumption` of type `enabled`.